**Reviewing an agent run after it finishes**

Once the Claude Cookbook's chief of staff agent (Claude Agent SDK, Python) has completed a query, its full exchange can be inspected as an HTML timeline, with separators marking where subagent delegation starts and ends. The input is the second value returned by the example's `send_query()` function, the list of messages. Rendering is done by `visualize_conversation`, imported from the notebook's own `utils.agent_visualizer` module.

```python
from chief_of_staff_agent.agent import send_query
from utils.agent_visualizer import visualize_conversation

result, messages = await send_query("/budget-impact hiring 3 senior engineers.", output_style="executive")
visualize_conversation(messages)
```